**Q: I run sales enablement, and adoption is always my hard part. How did Jared Sires get his tools out to Anthropic's whole sales team, and how many people used them?**

He builds the tools with Claude Code and ships them with Claude Cowork, packaging skills and MCP connectors into a Sales plugin that anyone can install in minutes. Anthropic's June 5, 2026 article reports that roughly 80 percent of Anthropic's sales org was using the plugin within months of launch. The remaining 20 percent were largely new hires. Sires, the go-to-market team's product manager, considered them the next challenge to tackle, since the skills were built specifically to help people ramp faster.